Thin tools that pass their results straight through are one of the patterns a review of an existing commerce agent can turn up. The alternative in anthropics/commerce-agents gives each system a single method, returns typed results, and includes nothing that charges. Guidance on this design lives in the commerce-architecture skill of the commerce-builder Claude Code plugin, and the code that implements it is found in the shopping or merchant role's `backend.py` and `tools/registry.py`.